**How an async tool loop knows it is finished**

A `while True:` loop around the Claude Messages API needs clear stopping points when tools run in the background. One is an ended turn with no background call left. Another is an ended turn followed by 30 minutes (`MAX_IDLE_SECONDS = 1800`) in which no running call completes. Both leave through the same lines, because both produce no late results from background calls:

```python
late_results = take_finished(MAX_IDLE_SECONDS)
if not late_results:
    return
```

The remaining stop is a response whose `stop_reason` is something other than `tool_use` or `end_turn`, such as `max_tokens`, and it isn't stored. These are the normal exits of `run_loop` in Anthropic's Python async tools tutorial.